"A request may have ONLY ONE applicable intent" is the rule that restricts Claude to a single label per ticket in Anthropic's example routing prompt. Claude is told to include only the most applicable intent from a list of three:

```text
<intents>
<intent>Support, Feedback, Complaint</intent>
<intent>Order Tracking</intent>
<intent>Refund/Exchange</intent>
</intents>

A request may have ONLY ONE applicable intent. Only include the intent that is most applicable to the request.
```

Despite its commas, `Support, Feedback, Complaint` is one intent.